**Q: Claude Code on Agent Platform gives me a "model not found" 404. I've checked the model ID three times and it's spelled right. What else could it be?**

Check two things on the Google Cloud side. First, open Model Garden for your project and confirm that the model is Enabled.

Second, verify that the model is available in the location you specified. On Google Cloud's Agent Platform (formerly Vertex AI), some models are offered only on `global` or on multi-region locations such as `eu` and `us`, and not in specific regions. An enabled model with a correct ID can therefore still return a 404 in Claude Code when you point it at a single region that doesn't offer that model.